**My understanding is that the Zoho Desk MCP connector can write to tickets, creating and assigning them, but only when it has been given the right permissions. Correct?**

Correct. The Zoho Desk listing on the Claude marketplace puts the condition first: "With the required permissions, it can create, update, assign, and manage support tickets and related records." Creating a new ticket, updating an existing one, and assigning one are all within the connector's reach, and the listing extends these abilities to records related to tickets. Each of these actions depends on the connector holding the required permissions. The connector lets an AI assistant carry out this work on customer support data from natural-language requests.